A student named Tomás built a flashcard generator on the Claude API and turned on a setting meant to save money. His very first test call showed no saving at all, and he suspected he had configured it wrongly.

What he saw is normal behavior for prompt caching, the Claude API feature that stores repeated content for reuse. The first request has nothing to read yet, so it writes the content into the cache. The requests that follow read from that cache, and the same content does not have to be processed again.

Tomás can confirm this by sending the identical request twice. The first response reports written tokens in `cache_creation_input_tokens`, and the second reports them as read in `cache_read_input_tokens`. The second call has to arrive while the cache is still alive, which by default means within 5 minutes.